"The AI Investment Firm," published by Anthropic, advises venture and growth investors to start with Claude on sourcing, founder and market diligence, and portfolio KPI roll-ups, where KPI stands for key performance indicator. According to the guide, the process that is distinctive to this strategy is "turning sparse, messy company data into a comparable view."